**Q: Everyone on my team shares the server API key for our self-hosted Claude Managed Agents deployment. How do we keep callers apart without spinning up a deployment per person?**

Within a single deployment, single sign-on and roles keep callers apart. The setup has three parts:

1. Turn on single sign-on.
2. Map groups to the `developer` or `user` role.
3. Keep the server API key for administrators.

Roles limit the requests that a caller makes with their own token. They don't separate environments: every caller with a role can run sessions in every environment of the deployment. If some callers must not use the systems that certain workers reach, put those workers in a separate deployment.